Automating an entire go-to-market (GTM) motion is the goal that one Claude marketplace listing gives for agents that users build and configure from Claude. Three listed tools deal with those agents, namely `get-agents`, `create-or-update-agent` and `delete-agent`. The agents are called Clarify Agents, and the listing is that of the Clarify plugin, which connects the Clarify CRM (customer relationship management) system to Claude.